**Q: Why store prompts at all for Mythos-class models? Couldn't Anthropic check each request as it arrives and then throw it away?**

Checking one request at a time misses attacks that only show up across many requests. Best-of-N jailbreaking is one example: an attacker sends hundreds of slightly different versions of a prompt, hoping one gets through. Bigger misuse patterns, such as state-sponsored espionage or data extortion campaigns, surface only when Anthropic's safeguards classifiers can look across a large number of requests.

Catching these threats means analyzing prompts and outputs together. That is why Anthropic temporarily retains them, for 30 days, for covered models, which are Mythos-class models and similarly capable future models that it designates.